Each morning a reliability program manager wants three things from Datadog: the most severe outages still open, the follow-up tasks on each, and any write-ups linked to them.

The `datadog-api` skill in Anthropic's claude-tag-plugins repository lists an incident endpoint for each. All of them are unstable/beta, and the skill's reference cautions that their shapes may shift.

To find active SEV-1 incidents she calls `GET /api/v2/incidents/search` with its `query` parameter set to:

```
state:active severity:SEV-1
```

With an incident's ID, `GET /api/v2/incidents/{id}/relationships/todos` returns its todo items. Attachments such as postmortem links live at `/api/v2/incidents/{id}/attachments`, which supports GET for reading them and PATCH for changing them.